**Question:** Every Compliance API guide I've skimmed starts with "create a key." Does that apply if we reach Claude through Claude Models on Google Cloud (Anthropic managed)?

**Answer:** It doesn't. On Claude Models on Google Cloud (Anthropic managed), calls to the Compliance API authenticate with the platform's credentials instead of a key. Claude Platform on AWS works the same way, using that platform's credentials. The key types you've been reading about, the Compliance Access Key (`sk-ant-api01-...`) and the Admin API key (`sk-ant-admin01-...`), aren't what you use on these two platforms. The "How the Compliance API works" page has the details on calling `/v1/compliance/*` with platform credentials.